**Q: Someone on our finance side made a personal key to test Claude and gets "The account linked to this API key does not have permission for this endpoint." Why?**

A: A personal Developer API key acts as its owner, with the owner's roles. When the owner's role in the workspace named by the `anthropic-workspace-id` header doesn't allow the request, the Claude API returns a 403 `permission_error`, and `The account linked to this API key does not have permission for this endpoint.` is the kind of message it carries.

Look at the role your colleague holds in that workspace. Workspace Billing and Workspace User, for example, can't send Messages requests. The request needs a key whose owner has a role there that permits it, and an organization admin can change a person's role.